# How to Connect Snowflake to Claude Tag

Setup has three stages: preparing a credential in Snowflake, saving the connector in Claude Tag's admin settings, and checking the result from a channel.

## In Snowflake

1. Create a Snowflake user dedicated to the agent.
2. Give that user a read-only role, scoped to the databases and schemas Claude should query.
3. Open Snowsight, Snowflake's web interface. Under **Governance & security** and then **Users & roles**, generate a programmatic access token for the new user. Snowflake's guide to these tokens is at https://docs.snowflake.com/en/user-guide/programmatic-access-tokens.
4. Note the date. Tokens expire after 15 days by default, so plan to rotate the credential.

## In Claude Tag

1. Go to **Organization settings > Claude Tag > Claude's connectors**.
2. Click **Add** and select **Snowflake**.
3. Complete both fields of the connect form:

| Field | What to enter |
| :- | :- |
| Claude's programmatic access token | The token you generated in Snowsight |
| Allowed websites | Your Snowflake account's host, such as `yourorg-youraccount.snowflakecomputing.com` |

4. Decide on reach before saving. The first credential added for a service from this tab is on in every workspace and channel as soon as it is saved.
5. Click **Connect** to save the connector.

## In a channel

Pick a channel where the connector is on, start a new thread, and send this message:

```text
@Claude what can you access from this channel?
```

Claude replies with a list, and Snowflake is on it once the connector is live.